**Q: I opened an incognito chat and asked Claude to build me a spreadsheet file and run a quick script. It couldn't do either. Did I switch something off by mistake?**

Probably not. If you have the new Claude experience, Claude can't create files or run code in incognito chats, which are the temporary conversations that aren't saved to your chat history or to Claude's memory. Both of your requests fall under that limit. Since an incognito chat can't be converted to a regular chat once started, you would need to begin a new regular chat for this work. To keep that chat away from memory, turn off "Memory" in the "+" menu before sending your first message.